The head of development at a regional insurer wants to hear, in her own language, how domestic companies have brought AI into their engineering work. She looks for peer talks she could cite to her board.

The Code with Claude Tokyo agenda listed six such sessions by Japanese companies, all presented in Japanese. Rakuten Group had "Rakuten's AI-nization: Autonomy × empowerment", and Mizuho Financial Group had a talk on building an AI-native engineering organization. Nomura Research Institute's session concerned picking models with business-task benchmarks in a continuous eval loop. CyberAgent / MG-DX covered moving from "AI-assisted" to "AI-delegated" development, freee presented under "Rebuilding SaaS for AI", and Mercari addressed its move toward human-on-the-loop, AI-native software development. The six were scheduled at separate times (12:00, 13:50, 14:35, 15:20, 16:05 and 16:50) across the main and breakout stages, so she could attend each one.